Suppose Claude must extract product attributes whose names vary from one input to the next. Structured outputs only return keys that the JSON schema lists, so an open-ended object won't work. Model the data as a list of pairs instead, with one entry per attribute. The schema is an array whose items each hold `key` and `value`:

```json
{
  "type": "array",
  "items": {
    "type": "object",
    "properties": {
      "key": { "type": "string" },
      "value": { "type": "string" }
    },
    "required": ["key", "value"],
    "additionalProperties": false
  }
}
```